Pinned MCP tool lists (beta) protect conversations that use the MCP connector with Claude Opus 5.6. Without a pinned list, a change to an MCP server's tools can fail the prefix check, the Claude API's test that the `system` prompt, `tools`, and messages before a returned thinking block haven't changed. Since a failed check gives a 400 error by default, pinning is a preparation step when migrating MCP connector code to Claude Opus 5.6.